A newsroom's copy-editing tool sends a long house style guide as its system prompt with every article. The developer wants to flag precisely that guide for reuse, but her `system` value is a plain string, which has nowhere to attach a setting.

Manual cache control in Claude API prompt caching works on content blocks, so the fix is to change the shape of `system`. In the TypeScript SDK she passes an array of text blocks. The block has `type: "text"`, the guide in `text`, and `cache_control: { type: "ephemeral" }` as the marker.

```typescript
const response = await client.messages.create({
  model: "claude-opus-5-6",
  max_tokens: 16000,
  system: [
    {
      type: "text",
      text: styleGuide,
      cache_control: { type: "ephemeral" },
    },
  ],
  messages: [{ role: "user", content: articleDraft }],
});
```

Here `styleGuide` and `articleDraft` are her own strings. Written this way, the entry gets the default lifetime of 5 minutes.